A freelance copywriter named Amara has a client whose webinar signup page is an Unbounce AI Builder v1 page. She needs to change that page and later start a second one of the same kind, and she would like guidance for doing so from Claude.

The Unbounce Landing Page Builder plugin in the Claude marketplace includes a skill for this, mcp-ai-builder-authoring. It explains how to build or edit an Unbounce AI Builder v1 page through Unbounce MCP, so it covers both of her tasks. The tools it names include these five:

```
get_ai_builder_catalog
create_ai_builder_page
get_ai_builder_document
edit_ai_builder_page
create_ai_builder_variant
```

The skill is specific to AI Builder v1 pages. Classic Unbounce pages authored from HTML/CSS/JS are the subject of a different skill in the same plugin, mcp-page-authoring.